The exec-tier template in the deal-team-summary skill (Anthropic's corporate-legal plugin, anthropics/claude-for-legal) is the brief for a board or exec sponsor. It carries a status line reading On track, Issues identified or Material findings, and a coverage figure giving the percentage of the VDR (virtual data room) reviewed. Material findings are capped at 3-5, one paragraph each, covering what the issue is, why it matters to the deal and what is being done. Decisions needed, such as a price adjustment, indemnity ask or walk-away trigger, name who decides and by when. A "Since last brief" section follows.